The inference data retention error for customer-managed encryption keys (CMEK) appears when Anthropic refuses to attach a key to a Claude workspace:

```text
CMEK keys can only be attached to workspaces in this organization that have inference data retention enabled.
```

It shows that the organization uses legacy zero data retention (Legacy ZDR), while a key needs a workspace that retains data. Switch the workspace to **Standard data retention**, and attach the key after that.